# Questions admins ask about Claude Tag's Federated agent access

**I manage a channel. Why can't I connect our gateway?**
Changing federated connections is reserved for an organization Owner or an admin with full Claude Tag management permission. Channel managers, and admins whose permission extends to specific channels only, can't connect a gateway, cloud role, or authorization server. The console tells them "Connecting a gateway needs full Claude Tag management permission. Ask an organization owner." or "This needs full Claude Tag management permission. Ask an organization owner." The person with permission makes the connection from their own account.

**Where is the page? I don't see it.**
**Federated agent access** is listed under **Claude Tag** in the admin settings sidebar, but the item is hidden from channel managers and channel-specific admins. Have an Owner or full-permission admin look. When it is absent for them too, the organization's compliance configuration excludes the feature, and it isn't available.

**The connection check keeps saying it can't run. Is there a way forward?**
Yes. When "The check can't run right now. Try again later, or skip the check and record why." persists, choose **Skip the check**, type a **Reason for skipping**, and click **Connect without the check**. A passed check can be recorded later by removing the gateway and reconnecting it.

**We hit the limit of 5 gateways. How do we make room?**
Find a gateway you no longer use in the **Gateways** table and click **Remove** in its row. A row held by an authorization server needs a prior step: click **Remove** for that server in the **Authorization servers** table, and afterward take its address out of the **Gateways** table.